**Clinical Trial Forecast: recording a web-built group search**

The Clinical Trial Forecast skill in Anthropic's anthropics/life-sciences repository records a group's search in a specific way when the list of NCT ids was built from web search. Two values are fixed:

```
"source": "web search"
"total": null
```

A note is added saying that the list is incomplete. This form is used only in a run that has no registry connector and no web fetch but may use web search.